Observability platforms accept span content up to some size, so a request that creates a Claude API telemetry destination (an OTLP endpoint for OpenTelemetry spans) should state a size, in bytes, that yours accepts. Java and PHP developers write it as `traces.maxContentBytes`, and C# and Go developers write `Traces.MaxContentBytes`. Elsewhere the name is `traces.max_content_bytes`. Later work, such as testing, listing, changing or deleting a destination, or adding or removing a single workspace, goes through the other methods of the telemetry destinations API.